The Windsor.ai for CRM plugin, found in the Claude marketplace, lets users put questions about their customer relationship management (CRM) data to Claude. Its listing names seven subjects that a user can ask about: new leads, leads by source, pipeline by stage, won and lost deals, leads without follow-up, recent appointments and duplicate contacts. The plugin reaches the CRM through Windsor.ai.